# Reading Guide: Choosing an Anthropic Case Study on Claude in Security Work

Anthropic has published several accounts of security teams working with Claude. The one to start with depends on the job a reader wants to study.

**If the job is handling security alerts,** read the May 12, 2026 article on the threat detection platform that Anthropic's own cybersecurity team built with Claude Code. The account comes from Jackie Bow, who is identified as technical lead for the Detection Platform Engineering team at Anthropic. She described tools, built using Claude Code, that automate alert triage (deciding which alerts need attention) and speed up investigations.

**If the job is investigation by long-running agents,** watch the on-demand webinar "Long Running Agents: How Outtake built a cyber investigator on Claude." Anthropic's webinar presents Outtake's investigator as a fleet of cyber agents, built because AI has been lowering the cost and raising the speed at which bad actors operate online.

**If the job is reviewing government systems,** read Anthropic's July 6, 2026 article on the Government of Alberta. It reported that Alberta had been reviewing its systems, finding vulnerabilities, and fixing them with Claude Code, drawing on Opus models and Sonnet models alike.

**If the job is learning what Anthropic's partners do,** read "How our partners are putting Opus to work for cybersecurity," dated May 21, 2026. Wiz, Palo Alto Networks, and Accenture were the companies that Anthropic named. It said that they were using Claude Opus for faster discovery and repair of vulnerabilities and for deploying AI defense at scale.